Xcode comes first, the Claude Console second, and Swift code last when preparing an iOS or macOS app to reach the Claude API with no shipped key. In Xcode, the app target gains a capability named **App Attest** under **Signing & Capabilities**. An organization admin who has the Apple Developer Team ID then creates an app integration at `platform.claude.com/keys/app-integrations` and finds its client ID on the **Overview** tab. Handing that ID to `.appAttest(clientID:)` in the beta Claude for Foundation Models package (OS 27 betas required) completes App Attest setup.